# Design Note: Three Ways to Retire an MCP Feature

When the Model Context Protocol (MCP) set out to drop Roots (directory and file guidance from client to server), Sampling (LLM completions that a server requests through the client) and Logging (log messages from server to client), SEP-2577, created 2026-04-14, weighed three paths.

**How the candidates were chosen.** A core contributor meeting identified these three as having the weakest adoption-to-complexity ratio. The SEP added that each has viable alternatives outside the protocol, and that none is critical to the resource/tool/prompt interaction model that defines MCP.

**Path A: move them to extensions. Rejected.** The extensions mechanism, SEP-2133, specifies that an implementation must behave as if an extension is not present unless that extension is provided. Roots, Sampling and Logging were already implemented in many clients and servers as core features. Retrofitting the absent-unless-provided logic into existing SDKs, especially across multiple protocol versions, would have been complex and error-prone.

**Path B: remove them immediately. Rejected.** Adoption was low but not zero. Cutting features that were still in use would have caused unnecessary churn and disruption for users, for client and server owners, and for SDK builders.

**Path C: deprecate, then remove. Accepted.** Compared with Path A, this asked less of existing code: implementations could keep using the features as-is during the transition period and simply stop once the features were removed. Compared with Path B, it supplied a window in which the ecosystem could migrate at its own pace.

The two rejections start from related observations. Path A failed because the features were already built into many implementations, which made restructuring them costly. Path B failed because people still relied on them, which made a sudden cut disruptive.

SEP-2577 has Final status and records the design as accepted; later changes appear in the current MCP specification and its changelog.